A small game studio has one programmer on a JetBrains IDE, one on Cursor, one on an underpowered laptop, and one who lives in plain Vim. The founder asks which of them can share a single isolated setup for Claude Code.

Three of the four can, using a dev container. A dev container is an identical, isolated environment that runs as a Docker container, on the person's own machine or on a cloud host such as GitHub Codespaces. The programmer with the weak laptop can take the cloud route. An editor then connects to the container, provided it supports the Dev Containers spec, as VS Code, GitHub Codespaces, JetBrains IDEs and Cursor do.

Plain Vim lacks dev container support, and editors without it fall outside this workflow. The Vim user would need one of the supporting editors to join it.